Ctrl+M, Ctrl+[ and Ctrl+I are reserved shortcuts in Claude Code, meaning they cannot be rebound in `~/.claude/keybindings.json`. The reason is how each one arrives: Claude Code always receives Ctrl+M as Enter, Ctrl+[ as Escape, and Ctrl+I as Tab. One version condition applies to Ctrl+[. In terminals that use the Kitty keyboard protocol, receiving it as Escape requires Claude Code v2.1.242 or later.